"Undefined did something" is what a travel agency's Slack-style notifier prints for some of its Claude events. Its code reads an email address from the performer of every event, assuming a person is always behind it.

The Compliance API Activity Feed models the performer differently. The `actor` field of each Activity object is a discriminated union: `actor.type` decides which other fields exist, so the code has to check that value before reading anything else. Seven types are documented:

- `user_actor`
- `api_actor`
- `admin_api_key_actor`
- `unauthenticated_user_actor`
- `anthropic_actor`
- `system_actor`
- `scim_directory_sync_actor`

A `user_actor` carries `email_address`, while an `api_actor` carries `api_key_id` and a `system_actor` carries a nullable `service`. The notifier should branch on `actor.type`, choose a label field per branch, and pass through any value it does not recognize.